**Workload Identity Federation for Managed Agents applications**

A Workload Identity Federation rule is the preferred way for your application to authenticate to the Claude API in a deployment of Claude Managed Agents (beta). Where you can use one, enable the rule in one workspace only. Where you cannot, the fallback is an API key scoped to one workspace. On Claude Models on Google Cloud (Anthropic managed), review how access works through Google Cloud IAM before relying on workspaces to limit access.